**A cost dashboard that overstates cached traffic**

An internal spending dashboard at an e-commerce firm multiplies every model's input price by 0.1 to estimate the cost of reused prompt content. After the team adds newer Claude models, its estimates run higher than the real charges.

The error comes from using one multiplier. With prompt caching on Claude Platform, the price of a cache read (reusing content already stored in the cache) depends on the model:

| Share of base input price | Models |
| :-- | :-- |
| 2.5% | Claude Fable 5.2, Claude Mythos 5.2, Claude Fable 5.1, Claude Mythos 5.1 |
| 5% | Claude Opus 5.6, Claude Opus 5.5, Claude Sonnet 5.6, Claude Sonnet 5.5 |
| 10% | Other models, such as Claude Mythos 5 |

The dashboard should store a rate for each model. Claude Mythos 5 reads cost $1 per million tokens, while Claude Fable 5.2 reads work out to $0.20 from its $8 base.